**Which group's allowlist judges an organization-wide marketplace**

At a retailer, Hannah gave the mobile team and the infrastructure team different server-managed Claude Code settings, each with its own `strictKnownMarketplaces` allowlist of approved plugin marketplace sources. She added the company's new plugin repository to both teams' lists, then tried to add it on claude.ai as a marketplace for the whole organization, and claude.ai refused it.

When groups have different settings, claude.ai checks a marketplace added for the whole organization against the allowlist in the catch-all configuration, called **Everyone else**. The team lists don't decide this check. Hannah adds the repository to the allowlist in **Everyone else**:

```json
{
  "strictKnownMarketplaces": [
    { "source": "github", "repo": "your-org/approved-plugins" }
  ]
}
```